**Ordering a message when the user cuts in**

"Is it done yet?" arrives while your application is leaving Claude's `wait` call unanswered. End the hold and build one message holding the wait's answer and any late results (output from earlier slow calls), with the user's text last. When work is still running afterward, extend the answer's `content`:

```json
{
  "type": "tool_result",
  "tool_use_id": "toolu_02",
  "content": "No news. The wait ended after 30 seconds. If a message from the user follows that you have not answered and it needs a tool call, make that call now. Otherwise write your reply in a response with no call, even if you can only say that the work is still running. Do not call wait in that response."
}
```

Everything after the space that follows "seconds." is the addition Anthropic recommends for async tools on the Claude API, with a model that supports them.